Every morning Lucía, a logistics planner, compares each delivery date with the day before it. Her company is moving from MySQL to Databricks, and she asks how to step a date back by one day on the new platform.

The data-context-extractor skill, in the data plugin of Anthropic's knowledge-work-plugins repository, has a SQL dialect reference that lists the expression for each warehouse:

```sql
-- BigQuery and MySQL
DATE_SUB(date_col, INTERVAL 1 DAY)
-- Snowflake
DATEADD(DAY, -1, date_col)
-- PostgreSQL/Redshift
date_col - INTERVAL '1 day'
-- Databricks/Spark SQL
DATE_SUB(date_col, 1)
```

Lucía keeps the function name `DATE_SUB` but drops the `INTERVAL 1 DAY` wording, since the Databricks form takes a plain `1`. Snowflake adds a negative number with the unit first, and PostgreSQL/Redshift subtracts a quoted interval using the minus sign.